Ten minutes after Yusuf sent Claude a stack trace, the task still shows as running and the conversation has gone quiet. He is about to send the same request again, convinced it froze.

He is working in a Claude Code project, the public-beta feature where Claude starts a thread for each task and reports in one project conversation. A thread that shows as running with no new messages is usually still working, because Claude doesn't post each step a thread takes. A new cloud thread also provisions its cloud environment before Claude begins, so the first update takes a moment. Yusuf should open the thread to see what it's working on. If the thread is waiting on a permission prompt, he answers the prompt there, in the thread.